**New to Cargo here. How do I scaffold the project for the Rust MCP client tutorial, and which file does my code go in?**

The Rust Model Context Protocol (MCP) client tutorial (docs version 2026-07-28) starts with two shell commands:

```bash
cargo new mcp-client-rust
cd mcp-client-rust
```

Next you replace the contents of `Cargo.toml`. Its package table selects the 2024 edition of Rust:

```toml
[package]
name = "mcp-client-rust"
version = "0.1.0"
edition = "2024"
```

A `[dependencies]` table follows in that same file. The client code itself belongs in `src/main.rs`: open it and replace its contents with the imports, types and methods as you build the client up. Rust and Cargo 1.88 or newer are required for this tutorial.